# How to archive a workload identity federation rule with curl

A federation rule binds an external OIDC identity to Anthropic so that the identity can exchange for an OAuth access token. The Claude API's beta Archive Federation Rule endpoint retires such a rule.

**1. Get the right credential.** The endpoint needs an OAuth access token that has the `org:admin` scope. Run this command to obtain one, or get one from a workload identity federation rule:

```bash
ant auth login --scope org:admin
```

An Admin API key will not be accepted.

**2. Find the rule's ID.** The route is `POST /v1/organizations/federation_rules/{federation_rule_id}/archive`. Its one path parameter, `federation_rule_id`, is a string that identifies the rule to archive.

**3. Send an empty-body POST.**

```bash
curl https://api.anthropic.com/v1/organizations/federation_rules/$FEDERATION_RULE_ID/archive \
    -X POST \
    -H 'Content-Length: 0' \
    -H 'anthropic-version: 2026-10-21' \
    -H "Authorization: Bearer $ANTHROPIC_API_KEY"
```

Despite its name, the variable `$ANTHROPIC_API_KEY` has to contain the `org:admin` OAuth access token from step 1. The `anthropic-version` header (a string) is optional, and so is `anthropic-beta` (an array of `AnthropicBeta` values), which this request leaves out.

**4. Read the result.** A successful call answers with HTTP 200 and the rule as a `BetaFederationRule` object.

**5. Repeat the call if you are unsure it landed.** The operation is idempotent. Archiving a rule a second time returns the rule with the `archived_at` timestamp from the first time.